**A hands-off build and test run**

Hana, a freelance web developer on a Mac, wants a script that has an agent build and test her project with its commands confined and approved automatically. Her tests start a local server.

The TypeScript Agent SDK does this through the `sandbox` option of `query()`:

```typescript
import { query } from "@anthropic-ai/claude-agent-sdk";

try {
  for await (const message of query({
    prompt: "Build and test my project",
    options: {
      sandbox: {
        enabled: true,
        autoAllowBashIfSandboxed: true,
        network: {
          allowLocalBinding: true
        }
      }
    }
  })) {
    if ("result" in message) console.log(message.result);
  }
} catch (error) {
  console.log(`Session ended with an error: ${error}`);
}
```

Here `enabled` turns on the sandbox, `autoAllowBashIfSandboxed` auto-approves Bash commands, and `allowLocalBinding` lets processes on macOS listen on ports and connect to localhost. The try/catch is there because a single-shot `query()` throws after yielding an error result, such as when the sandbox can't start, since `failIfUnavailable` defaults to `true`.